Imagine a coding assistant on Amazon Bedrock that should edit files, run shell commands and also look things up online. On the `bedrock-runtime` endpoint, Claude can cover the first two jobs with the Text editor tool and the Bash tool, and the Memory tool and Computer use tool are supported as well. The lookup job can't go to web search or web fetch. Together with code execution and advisor, they belong to the category called server-side tools, which `bedrock-runtime` does not support.